Code with Claude: Extended Tokyo, dated 11 June 2026, was added by Anthropic as a second day to its Code with Claude event. Anthropic explained that demand to attend Code with Claude in person "far exceeded our expectations." The company said it created the extra day, which was just for independent developers and early-stage founders, so that it could give more people access to the event experience.